A data analyst at a nonprofit is modeling records about her organization's Claude credentials in a spreadsheet. One question keeps coming up from her manager: who or what made each one? She needs to know how that information is shaped so she can set up her columns.

In the Claude API's beta organization API, the `BetaAPIKeyCreatedBy` object describes the actor that created the object. It has two fields:

```
BetaAPIKeyCreatedBy object
  type: "service_account" or "user"
  id: string
```

The `type` field gives the type of the actor, and it is either `"service_account"` or `"user"`. The `id` field is a string holding that actor's ID. Two columns are enough for her sheet: one for which kind of actor did the creating, and one for the ID that identifies it.